**A `tool_use` block authored by the application**

A `tool_use` block can be written by your code to hand a file to Claude through the Claude API. The file-reading tool must be declared on the first request or added later in a system message, and your code answers Claude's calls to it. Append the pair after the next user message, with the result directly behind the call. Claude answers afterward.

```json
[
  { "role": "user", "content": "Run the tests again." },
  {
    "role": "assistant",
    "content": [
      { "type": "tool_use", "id": "toolu_app_agents_md_1", "name": "read_file", "input": { "path": "AGENTS.md" } }
    ]
  },
  {
    "role": "user",
    "content": [
      { "type": "tool_result", "tool_use_id": "toolu_app_agents_md_1", "content": "The file's text" }
    ]
  }
]
```